The PayPal MCP server in the Claude marketplace lists three subscription tools: `create_subscription`, `create_subscription_plan` and `cancel_subscription`. Subscriptions and subscription plans have separate create tools, and the third name refers to cancelling a subscription. The server, whose abbreviation MCP stands for Model Context Protocol, enables AI agents to interact with the PayPal platform.